# Worked example: what one login can do with Managed Agents through Terraform

Maya uses the Anthropic Terraform provider on the Claude API to set up Claude Managed Agents. Her configuration holds an agent (`anthropic_beta_agent`), an environment (`anthropic_beta_environment`), a skill (`anthropic_skill`), a memory store (`anthropic_beta_memory_store`) and a memory (`anthropic_beta_memory`). These resources are created once, in the workspace that the provider acts in, and outlast individual sessions.

**Scope comes first.** Maya signs in with the default scopes, which is what Managed Agents resources need from a login. Had she passed `--scope org:admin`, that scope would have replaced the defaults.

**Role comes second.** A login carries the role of the person who made it. Maya has the user role in the organization and no developer role in the workspace, which gives these results:

| Resource | Read | Create, change or destroy |
| --- | --- | --- |
| Agent, environment | Allowed | Refused by the API |
| Skill | Needs a developer role | Needs a developer role |
| Memory store, memory | No developer role needed | No developer role needed |

Deployments, vaults and vault credentials would follow the first row, and the billing role would give the same outcome as user.

**Ways forward.** Maya needs at least a developer role. It can be granted in the organization or in the workspace that her login acts in, and in that workspace Workspace Limited Developer is enough.

Swapping the login for her personal key scoped to the workspace does not escape the limit. Her role restricts that key as well, including on skills and on reading environments. An Admin API key is no help either, because Managed Agents resources do not accept one. Besides a default-scope login, the accepted credential types are a workspace-scoped Developer API key and a federation profile whose rule has `workspace:developer`, the only federation scope that works.